**I made the Claude Code accent purple, and now the spinner animation fades into a color that doesn't match. How do I fix it?**

Override the shimmer token along with its base token. The lighter color in the spinner's animated gradient comes from a paired shimmer variant, so a new `claude` value can end up beside the preset's `claudeShimmer`. Six tokens in a Claude Code custom theme have such a partner: `claude` has `claudeShimmer`, `warning` has `warningShimmer`, `permission` has `permissionShimmer`, `promptBorder` has `promptBorderShimmer`, `inactive` has `inactiveShimmer`, and `fastMode` has `fastModeShimmer`.

In your theme file in `~/.claude/themes/`, set both halves of the pair:

```json
{
  "base": "dark",
  "overrides": {
    "claude": "#a78bfa",
    "claudeShimmer": "#ddd6fe"
  }
}
```